**Q: Can I stop or change a tool call before my Agent SDK agent executes it?**

Yes, with hooks. In the agent loop of the Claude Agent SDK, available for TypeScript and Python, Claude requests tool calls, the SDK runs them, and the results go back to Claude automatically, without control returning to your code between turns. Hooks are the SDK feature that lets you intercept, modify, or block tool calls before they run. If Claude requests a `Bash` command or an `Edit` to a file, a hook lets you change that call or prevent it from executing.